**Bash sandbox not running on Ubuntu**

On Ubuntu, Claude Code's Bash sandbox can fail to run because the operating system limits user namespaces through AppArmor. That limit can stop bubblewrap, the program that runs the sandbox. Treat it as a Bash sandboxing problem when troubleshooting. Claude Code identifies this cause with the message `Ubuntu's AppArmor restriction on user namespaces stops bubblewrap here`.